The create-cowork-plugin skill in Anthropic's anthropics/knowledge-work-plugins repository sets four structure rules for a Claude Cowork plugin:

- The manifest `.claude-plugin/plugin.json` is always required.
- Component directories (`skills/`, `agents/`) go at the plugin root, not inside `.claude-plugin/`.
- Directories are created only for components the plugin actually uses.
- All directory and file names use kebab-case, meaning lowercase with hyphens.